A help-desk software company intends to use one set of ticket-triage instructions with three Claude models. The tester assigned to it knows she must try each model but is unsure what to look for in each run.

The instructions are an Agent Skill, and since Skills act as additions to models, each model raises its own testing question:

* **Claude Haiku** (fast, economical): does the Skill provide enough guidance?
* **Claude Sonnet** (balanced): is the Skill clear and efficient?
* **Claude Opus** (powerful reasoning): does the Skill avoid over-explaining?

She can feed the same sample tickets to each model with the triage Skill available. In the Claude Haiku runs she looks for places where guidance is missing. In the Claude Sonnet runs she judges clarity and efficiency, and in the Claude Opus runs she looks for explanation that could be cut.